An empty list sent in a Bundle repositories update clears every entry from that list of a Claude Tag Bundle. To drop just one GitHub repository, send the list that holds it with that entry left out. Before removing a repository, look for access that would remain after the removal, for example through a different Bundle. These updates go through the Claude Tag API, which is a beta for Claude Enterprise organizations only.